**Do schemas have to be flat?**

I've been writing fields like `origin_code` and `origin_name` side by side because I thought `Anthropic::BaseModel` in the Anthropic Ruby SDK only handled simple values. Can a field be an object?

**Answer:** Flattening isn't necessary. Any other subclass of `Anthropic::BaseModel` can serve as a field's type, which produces a nested object. Define the inner class, then name it where the type goes:

```ruby
class Airport < Anthropic::BaseModel
  required :code, String
  required :name, String
end

class FlightSearch < Anthropic::BaseModel
  required :origin, Airport           # Nested object
  optional :alternate, Airport, nil?: true
end
```

`FlightSearch` uses `Airport` twice. The `origin` field must be provided as an airport with a `code` and a `name`. The `alternate` field has the same shape, but it may be omitted or be nil because it is `optional` with `nil?: true`.